**Being notified only when a check fails**

An engineer following a GitHub pull request from Slack may want every CI result recorded in the thread but a notification only for bad news. The wording of a Claude Tag subscription request controls this. After asking `@Claude` to subscribe to the pull request, such as PR #519 in `acme/data-pipeline`, add "When CI finishes or a review arrives, post here, and tag me if anything failed." With the tag tied to failure, a passing run still gets its post, and the engineer is not notified.